**Q: Two Claude API workloads broke when their identity providers rotated signing keys. One recovered by itself and the other is still down. Why the difference?**

Compare the `jwks.type` on the two Workload Identity Federation issuers. That setting controls how Anthropic gets the JWKS, the set of public keys that verifies token signatures.

With `discovery` or `explicit_url`, Anthropic fetches the JWKS and caches it. Tokens signed by a newly published key might fail with a signature error for up to 1 minute, until the cache refreshes. That pattern fits the workload that healed.

An `inline` issuer holds keys that you supplied, and it never refreshes them automatically. All of its exchanges fail signature verification until you update the issuer configuration with the new JWKS, so waiting will not bring that workload back.